**Check the Data retention page when key settings are hidden**

What is selected on the Claude Console's **Data retention** page matters to platforms offering Enterprise Frontier Safeguards (EFS): it should be **Organization**. Your role matters too, and it should be Organization Admin. With both confirmed, count the time since you received EFS access. Once a day has passed with no change, turn to support or to your Anthropic account team. These are the steps for a missing **Encryption keys** control.